Yusuf added a wrapper tool to his delivery dispatch bot so Claude can request several lookups at once. He wonders how many answers to send when the wrapper holds two lookups.

The answer is one. In the Claude Cookbook batch tool pattern (March 5, 2025, Python, Claude Messages API), `batch_tool` is a meta-tool that wraps invocations of other tools. A call to it is a single `tool_use` block, so it is answered by a single `tool_result`. The helper `process_tool_with_maybe_batch` runs each wrapped invocation through `process_tool_call`, which runs a tool by name, and joins the outputs with newlines:

```python
if tool_name == "batch_tool":
    results = []
    for invocation in tool_input["invocations"]:
        results.append(
            process_tool_call(invocation["name"], json.loads(invocation["arguments"]))
        )
    return "\n".join(results)
```

That joined string becomes the result's `"content"`. The pattern is optional: Yusuf can skip it if the model already returns all calls in one turn.